`runtimeExecutable` and `program` are two fields that tell a `.claude/launch.json` configuration entry what to run for a preview in the Claude Desktop Code tab. `runtimeExecutable` is a string with the command, such as `npm`, `yarn`, or `node`, and the string array `runtimeArgs` carries its arguments. `program` is a string naming a script to run with `node`; the string array `args` is passed to it and is used only when `program` is set.

```json
{ "name": "my-app", "runtimeExecutable": "npm", "runtimeArgs": ["run", "dev"] }
```